**Q: I assumed "Manage all projects" in Claude Security was just a rename of "Triage all projects". Is it? And how would I spot it being changed?**

They are separate settings. "Triage all projects" governs whether members who have "View all projects" may also triage findings in every project in their workspace, except archived projects. "Manage all projects" goes further: it controls whether members who have "Triage all projects" may also manage every project in their workspace, including archived projects and projects not shared with them, and change any project's owner.

In the Compliance API (`GET /v1/compliance/activities`), a change to "Manage all projects" appears in a `ClaudeOrganizationSettingsUpdated` activity as an update with type `claude_security_manage_all_projects_enabled`. Its `previous_value` and `current_value` are optional booleans or null.